Linking a refreshed ID token to the correct user record takes a single comparison in signing in with Claude. The app looks up the identifier that it stored when the person first signed in and finds the same value in the new token: the `sub` claim. An ID token comes back from the refresh only if `openid` is among the refresh's scopes. This feature is offered as a Beta Service, which means that endpoints, parameters and behavior are subject to change.